**Q: I added `--available` to `claude plugin list --json` and my parser broke. What shape does it return now?**

With both flags, Claude Code prints one object instead of an array. Its `installed` field holds the usual array of installed-plugin objects. Its `available` field has one object for each marketplace plugin that isn't installed or is installed only for other projects.

```bash
claude plugin list --json --available
```

Objects in `available` have their own fields:

* `pluginId` is `name@marketplace`.
* `name` is the plugin's name in the marketplace.
* `marketplaceName` is the marketplace offering it.
* `source` is a string for a relative path and an object otherwise.
* `description`, `version`, and `installCount` appear when the entry has a description, when it declares a version, and when Claude Code has a count.